Suppose Claude calls a tool, and the application changes the assistant's thinking blocks before including that assistant message in the follow-up request. The Claude API rejects the follow-up with status 400 and the error type `invalid_request_error`. Developers can recognize this case by the text inside the error message: "`thinking` or `redacted_thinking` blocks in the latest assistant message cannot be modified".